**Q: I'm new to this. When it's time to set up the agents for a legacy code migration with Claude, where do I begin?**

Begin with the code modernization plugin. That is the recommendation Anthropic's forward deployed engineers give in their September 2026 article "How to prepare for AI-driven code modernization projects," which breaks a modernization into six steps. Step 5 is called "Build and refine the agentic workflow," and in it the team uses Claude Code to develop a customized dynamic workflow for modernizing the codebase. This workflow distributes the modernization across many smaller parallel subagent workstreams that produce the changes. It comes after four preparatory steps: defining the target, creating the certificate of correctness conditions, setting the promotion policy for reaching production, and putting prerequisites in place.